One account in a Claude Enterprise organization keeps its membership and role through a SCIM sync even when it is missing from the Identity Provider's directory or belongs to no group mapped to a role. SCIM directory sync, which otherwise adds and removes members automatically, passes over that account. Holders of the Owner and Admin roles get no such protection, because the exemption from SCIM reconciliation belongs solely to the organization's Primary Owner.